A furniture-restoration studio's developer wants her publishing script to skip the content check on its estimate-writing plugin whenever the check isn't being enforced. She has searched every response for a setting to test and found none.

No such setting is exposed. The Plugins API on Claude Platform has no field that shows whether content scanning is on, so the script cannot detect it. The default should be to behave as if scanning is on and handle a blocked version accordingly, unless she knows that it is off.

Suppose she does know that it is off. A scan then normally blocks nothing, and she can go on with the version. The stored result stays, though: if someone turns content scanning on later, it counts from then on. A version that read `fail` while scanning was off could then be withheld from members.